**Context-scoped rules in the Claude Cookbook content policy enforcement pipeline**

Context-scoped rules in the Claude Cookbook guide "Content policy enforcement with Claude" apply only where their scope matches, for instance a particular surface or ad channel. Similar content can therefore get different verdicts. Profanity in news comments fires `1.2a_profanity_news_comments` and is blocked, whereas profanity in the forum fires `1.2b_profanity_forum` and is merely flagged. A compliant wine ad is approved, but a wine ad in the email channel fires `5.2_no_alcohol_gambling_email` and is blocked. The policies behind these examples are synthetic and aren't compliance guidance.